Melso is a plugin listed in the Claude marketplace, at https://claude.com/marketplace/plugins/melso. Its maker is also named Melso, and the listing is marked "Anthropic verified". The plugin's description reads: "Work with your company's expenses, income, taxes and Gestiones in Melso." That line names four areas of a company's work, with Gestiones written as a capitalized term alongside expenses, income and taxes.